# Worked example: porting Claude Agent SDK telemetry from Python to TypeScript

A Python agent exports all three OpenTelemetry signals (traces, metrics and log events) over OTLP, the OpenTelemetry Protocol:

```python
import asyncio
from claude_agent_sdk import query, ClaudeAgentOptions

OTEL_ENV = {
    "CLAUDE_CODE_ENABLE_TELEMETRY": "1",
    "CLAUDE_CODE_ENHANCED_TELEMETRY_BETA": "1",
    "OTEL_TRACES_EXPORTER": "otlp",
    "OTEL_METRICS_EXPORTER": "otlp",
    "OTEL_LOGS_EXPORTER": "otlp",
    "OTEL_EXPORTER_OTLP_PROTOCOL": "http/protobuf",
    "OTEL_EXPORTER_OTLP_ENDPOINT": "https://collector.example.com:4318",
    "OTEL_EXPORTER_OTLP_HEADERS": "Authorization=Bearer your-token",
}


async def main():
    async for message in query(
        prompt="List the files in this directory",
        options=ClaudeAgentOptions(env=OTEL_ENV),
    ):
        print(message)


asyncio.run(main())
```

The variable names and values carry over unchanged. `CLAUDE_CODE_ENHANCED_TELEMETRY_BETA` stays because traces are in beta and require it. The import moves to `@anthropic-ai/claude-agent-sdk`, `async for` becomes `for await`, and the options become a plain object.

One line cannot be translated literally. Python merges `env` on top of the inherited environment, whereas TypeScript replaces the inherited environment with it. The port therefore spreads `process.env` before `otelEnv`, which keeps `PATH`, `ANTHROPIC_API_KEY` and the other variables.

The port also adds `CLAUDE_CODE_OTEL_DIAG_STDERR`, because a failed export raises no error in the application by default:

```typescript
import { query } from "@anthropic-ai/claude-agent-sdk";

const otelEnv = {
  CLAUDE_CODE_ENABLE_TELEMETRY: "1",
  CLAUDE_CODE_ENHANCED_TELEMETRY_BETA: "1",
  CLAUDE_CODE_OTEL_DIAG_STDERR: "1",
  OTEL_TRACES_EXPORTER: "otlp",
  OTEL_METRICS_EXPORTER: "otlp",
  OTEL_LOGS_EXPORTER: "otlp",
  OTEL_EXPORTER_OTLP_PROTOCOL: "http/protobuf",
  OTEL_EXPORTER_OTLP_ENDPOINT: "https://collector.example.com:4318",
  OTEL_EXPORTER_OTLP_HEADERS: "Authorization=Bearer your-token",
};

for await (const message of query({
  prompt: "List the files in this directory",
  options: { env: { ...process.env, ...otelEnv } },
})) {
  console.log(message);
}
```

With the diagnostic variable set to `1` next to the exporter variables, exporter errors become readable through the SDK. The TypeScript version reads them with the `stderr` option, which this snippet does not yet set. The Python counterpart is the `stderr` callback, used with the same environment variable.